**`-extfile` when signing the MCP tunnel server certificate**

`-extfile` passes an extension file to `openssl x509` while the tunnel's CA signs the proxy's server certificate. The manual Docker Compose install of MCP tunnels on Claude Platform (research preview) uses it in place of `-copy_extensions`, which exists only in OpenSSL 3.0 and later, so the command also works on OpenSSL 1.1.x. Here `/tmp/server.csr` is the signing request, `data/tls.ext` holds the extensions, and the result is a 90-day certificate at `data/tls.crt`.

```bash
openssl x509 -req -in /tmp/server.csr \
  -CA data/ca.crt -CAkey data/ca.key -CAcreateserial \
  -out data/tls.crt -days 90 \
  -extfile data/tls.ext
```